# Four Mistaken Assumptions About Restarting a Capped Managed Agents Session

A Claude Managed Agents session that has a budget (a cap on list cost) goes idle with `stop_reason: budget_reached` once spending reaches the cap. Developers often try to get it moving again in ways that do not work.

**"A new message will wake it up."** At the cap, `user.message` is rejected with a 400, as is any other event that would start new work. The error lists the only events accepted there, called settle events: `user.tool_confirmation`, `user.tool_result`, `user.custom_tool_result` and `user.interrupt`.

**"An interrupt is accepted, so it must reset something."** This TypeScript call succeeds against a session whose threads are all paused at the cap:

```ts
await client.beta.sessions.events.send(sessionId, {
  events: [{ type: 'user.interrupt' }],
});
```

The platform accepts the event and then ignores it. The session's state stays the same, the event is not persisted, and the event list shows no trace of it. Raising or removing the budget is what lets the session continue.

**"Some other event is the resume command."** No event of any type resumes a session paused at its cap. The lever is the session's budget: change it to a value above the list cost already consumed, or remove it by setting `"budget": null`. After the platform accepts the update, the paused work picks up automatically, with no follow-up event needed.

**"The new budget has to exceed the old one."** The new value is measured against consumed list cost, not against the previous cap. It can be higher or lower than the old cap, provided it is above the amount consumed. Budget amounts are in cents, so "500" means $5.